# True or false: operating EFS for end customers on Amazon Bedrock

Test yourself on Enterprise Frontier Safeguards (EFS) as run by a platform that serves Claude through Amazon Bedrock. Each end customer has a Bedrock project and a linked user profile. A Safety Case is a file of flagged transcripts produced when automated review finds possible misuse.

**1. `Converse` takes the project ID in a header.**
False. It takes `projectIdentifier` in the body and `user_profile_id` in `additionalModelRequestFields`. Headers carry the project for the other two APIs: `anthropic-workspace-id` for Messages and `X-Amzn-Bedrock-ProjectIdentifier` for `InvokeModel`, both with `user_profile_id` in the body. Streaming versions match.

**2. An AWS SDK call can combine a customer's project with an application inference profile.**
False. The project ID is passed as `projectIdentifier`, and a request naming an end customer's project can't use an application inference profile.

**3. Adding a comment field to a Safety Case response is harmless.**
False. The permitted fields are `schema_version` (`1`), `case_id` (taken from the Case file), `submitted_at` (for example `"2026-12-17T19:12:40Z"`), `determination` (for example `"no_violation"`), `policy_categories` and `verdicts`. Other fields cause the response to be dropped.

**4. A violation response lists at most four categories.**
True. Set `determination` to `violation` and copy up to four of the Case's `policy_categories` that you confirmed. Use `other` when none fits.

**5. A customer who serves Claude to their own customers needs only one user profile.**
False. Only their internal use gets EFS, so they need two user profiles.